**How config and secrets reach Claude apps gateway on ECS**

On Amazon ECS, the example deployment of Claude apps gateway (a sample to adapt rather than a supported production setup) delivers configuration and credentials by separate routes. The task definition passes the three secrets as the environment variables `GATEWAY_JWT_SECRET`, `OIDC_CLIENT_SECRET` and `GATEWAY_POSTGRES_URL`. The configuration is added at image build time, either by the example bundle's Dockerfile or by a custom one, and in both cases `gateway.yaml` has to land at `/etc/claude/gateway.yaml`.